**The event type starts with `user.`, so every `user.custom_tool_result` on a Claude Managed Agents stream is an echo of something my client posted, right? I count them as completed jobs.**

That count can be wrong once async tools (beta) are enabled. Your client sends `user.custom_tool_result` to report the outcome of a custom tool, but two other parties can produce it as well. The server writes the event when it closes a call, for example at an interrupt. A script, meaning one of the short programs the agent writes to make its tool calls, can also send it.

Seeing the event therefore doesn't establish that your code finished the job. If the server closed the call, it ignores your result while your code keeps running. Count completed jobs from your own records.